A telephony administrator at a car dealership group wants to trace past calls that went from the office phone system to the support center. He also wants the logged history of engagements.

Two historical log endpoints in the Zoom Contact Center API cover this, both in the Reports V2 (CX Analytics) tag. The Zoom plugin for Claude, in anthropics/knowledge-work-plugins, lists them in its Contact Center reference:

```
GET /contact_center/analytics/log/historical/journey
GET /contact_center/analytics/log/historical/engagement
```

The `journey` path lists historical Zoom Phone to Contact Center call journey data, under the operation ID `ListhistoricalZoomphonetozcccalljourneydata`. The `engagement` path lists historical engagement log data, under `Listhistoricalengagementlogs`. The `log` segment matters: `/contact_center/analytics/dataset/historical/engagement` is a separate endpoint that lists engagement dataset data. Both log paths are appended to `https://api.zoom.us/v2`.